`anthropic-workspace-id` is a Claude API request header whose value is a workspace ID. It must be set when the API key in use is a personal key or a service account key that is scoped to the organization. Applications built on the Anthropic Go SDK can select the workspace through a per-request option that the SDK provides.